# Admin note: organization settings that shape personal Claude account migrations

When members move personal Claude accounts (Free, Pro, Max, or Ultra) into a Team or Enterprise organization, several of the organization's settings decide what arrives and what is usable.

**HIPAA readiness and customer-managed encryption keys (CMEK), Enterprise.** With either one turned on, the organization can't receive data from a personal account. This holds whether the member or an admin starts the move. Members who want a copy can export their data first, without the original uploaded files.

**Memory.** Claude's memory from chats and projects moves unless the organization has memory turned off. Even with memory on, organization settings may stop some of it from moving. Claude Code memory and personal settings such as tool settings, notification preferences, and consents follow a separate rule: they move unless the member's organization account already has its own values set.

**Artifacts.** Items in a member's Artifacts tab move only if artifacts are available to that member in the organization. They arrive as private copies under new links, so old links and previews in moved chats may report lost access. Claude Data artifacts, other artifacts that store data, and a few other kinds don't move.

**Claude Design.** Systems and projects migrated since August 14, 2026 move, and those migrated before that date don't. "Turned off" and "not turned on yet" have different results. In the first case nothing from Claude Design moves. In the second, the systems and projects move and appear once Claude Design is turned on.

**Code execution and file creation.** If this is off, files Claude created in a member's chats move but can't be opened. Tell members to download those files before they migrate.